**What should a chat thread correspond to on the server?**

Every thread that a user sees needs a server-side counterpart that holds its transcript. The sample chat apps for Claude Managed Agents, a beta product, settle this the same way through different means. CopilotKit threads are mapped one by one via the AG-UI adapter, the assistant-ui thread list is made of these objects, and a Chat SDK conversation is a single persistent one. The object in all three designs is the managed session.